`BetaToolsetCallContext`, `BetaBrowserMemberName`, and `BetaBrowserMemberInput` type the three parameters of an `execute` hook on a beta browser toolset driver in the Anthropic TypeScript SDK. The override awaits the parent and reads the call ID with `ctx.toolUse?.id`. `MyBrowser` is your driver class and `log` your logger.

```typescript
import type { BetaToolsetCallContext } from "@anthropic-ai/sdk/helpers/beta/toolsets";
import type {
  BetaBrowserMemberInput,
  BetaBrowserMemberName
} from "@anthropic-ai/sdk/resources/beta";

class TracedBrowser extends MyBrowser {
  protected override async execute(
    ctx: BetaToolsetCallContext,
    name: BetaBrowserMemberName,
    input: BetaBrowserMemberInput
  ) {
    const result = await super.execute(ctx, name, input);
    log.info(`${ctx.toolUse?.id ?? "-"} ${name}`);
    return result;
  }
}
```